The #wg-ig-group-creation Discord channel is where creating a Model Context Protocol (MCP) Interest Group begins under SEP-1302, a proposal created on 2025-08-05. The person proposing the discussion group fills out a template there. A community moderator reviews it and calls for a vote in the private #community-moderators channel, and a majority positive vote by members over a 72-hour period approves creation. That approval can be reversed at any time, for example after more input comes in, and core and lead maintainers can veto.